Six ad platforms each get their own component, and each component's description carries the phrase "with Opus Growth". TikTok is handled by `tiktok-ads`, Snapchat by `snapchat-ads`, Reddit by `reddit-ads`, Pinterest by `pinterest-ads`, Meta (Facebook and Instagram) by `meta-ads` and LinkedIn by `linkedin-ads`. Together they form what is included in Social Ads by OG, a plugin listed in the Claude marketplace.